Fifteen to 25 clients per independent operator, and as many as 50 for a small team of three, are the client loads reported in an Anthropic case study on thought leadership content. The operator's part was to send interview prompts and collect insights, while generation and repurposing were left to the system. Such work was described as not economically viable before. The platform behind these numbers is Pressmaster, which runs on Claude.